**Just inherited a Claude API project. What's the Python one-off for an inventory of the Agent Skills it can use?**

Loop over `client.skills.list()` in the Python SDK. The results include the pre-built Skills that Anthropic manages as well as the custom Skills uploaded to the workspace, and `skill.source.type` shows which kind each one is.

```python
client = anthropic.Anthropic()

for skill in client.skills.list():
    print(f"{skill.id}: {skill.display_name} (source: {skill.source.type})")
```

If you care only about what the previous team uploaded, filter with the `source` parameter:

```python
custom_skills = client.skills.list(source="custom")
```